**`"auto_install"` compared with `"required"`**

`"auto_install"` and `"required"` are two values of `installationPreference` in `.claude-plugin/plugin.json`, used for plugins in the system-wide `org-plugins/` directory of Claude Desktop on 3P. Both install the plugin automatically for every user. They part ways afterwards. With `"auto_install"`, a user can uninstall the plugin and it stays uninstalled. With `"required"`, **Uninstall** is hidden, and a removed copy reinstalls at the next sync, which runs at launch or when a session starts.